A Linux user approves a website for her sandboxed commands. Most of her tools reach it, but one downloader cannot connect to anything. A known limitation of Anthropic Sandbox Runtime (srt) may explain this. On Linux, srt currently directs traffic through its proxies by means of the environment variables `HTTP_PROXY`, `HTTPS_PROXY` and `ALL_PROXY`. This works for most applications, but programs that don't respect these variables may ignore them and end up unable to connect to the internet. She should check whether her downloader honors those three variables. The srt README lists a future improvement for this area: support for `proxychains` with `LD_PRELOAD` on Linux, which would intercept network calls at a lower level and make bypass more difficult. It is listed as future work, not as an existing feature.